Code reviewers at a hotel-booking startup prefer chained futures to anonymous classes. One of their Java services lists Claude message batches (groups of requests submitted for batch processing) without blocking, and it has to log whether the listing reached the end or broke partway.

The Anthropic Java SDK supports that style on its asynchronous client. `autoPager()` fetches further pages automatically and returns an `AsyncStreamResponse`. After `subscribe(...)`, the chain continues with `onCompleteFuture()` and `whenComplete(...)`, as an alternative to implementing `AsyncStreamResponse.Handler`.

```java
CompletableFuture<BatchListPageAsync> pageFuture =
    client.async().messages().batches().list();

pageFuture.thenAccept(page -> page.autoPager()
    .subscribe(batch -> {
        System.out.println(batch);
    })
    .onCompleteFuture()
    .whenComplete((unused, error) -> {
        if (error != null) {
            System.out.println("Listing failed");
            throw new RuntimeException(error);
        } else {
            System.out.println("Listing complete");
        }
    }));
```

Here failure is detected with a null check: a non-null `error` means pagination failed, and `null` means there are no more items.